Prompts, Resources and Tools, the three main components that a Model Context Protocol (MCP) server can expose to a client such as Claude Code, differ in who controls them. Prompts, which serve as templates, are user-controlled. Resources, which give access to data, are application-controlled. Tools, which take actions, are model-controlled.